A new marketing coordinator types `@Claude` in `#launch-week` and asks for help rewording a rough announcement. The exchange continues in a thread, and he assumes that it is tucked away between him and Claude. He is surprised when a colleague replies with a suggestion about the second paragraph.

This is how Claude Tag, Claude's presence inside a team's Slack channels, is meant to behave. Everyone in a channel can read the threads where Claude works, and that includes admins. Moving into a thread doesn't narrow the audience: the request, Claude's progress, and the result are visible to every member of that channel. Before tagging `@Claude` in a channel, he should write with the whole membership in mind, just as he would for any other message posted there.